A Python command-line tool at a translation bureau prints the Claude caps for a workspace, then crashes partway down while joining model names into a string.

The crash comes from the `batch` group, whose `models` is null in the Claude Rate Limits API, or `None` in the Python SDK. Checking `entry.models` before the join fixes it:

```python
import anthropic

client = anthropic.Anthropic()

rate_limits = client.organization.workspaces.rate_limits.list(
    "wrkspc_01JwQvzr7rXLA5AGx3HKfFUJ",
    include_inherited=True,
)

for entry in rate_limits:
    models = f" ({', '.join(entry.models)})" if entry.models else ""
    print(f"{entry.group.type}{models}")
    for limit in entry.limits:
        print(f"  {limit.type}: {limit.value} ({limit.source.type})")
```

The outer loop fetches more pages automatically, so the tool needs no paging code. `include_inherited=True` adds the organization's values to the workspace's own overrides, and `limit.source.type` prints `workspace` for an override or `organization` for an inherited value. The default client reads the Admin API key from `ANTHROPIC_API_KEY`.